**Consent through Claude for the Microsoft 365 connector**

Consent through Claude is the option for a Microsoft Entra Global Administrator who has a Claude account. It grants tenant consent inside the standard connection flow:

1. Find Microsoft 365 and click "Connect."
2. Choose "Work or school account," if asked.
3. Authenticate with Microsoft 365 credentials.
4. Review and accept the requested permissions, checking the box that grants access on behalf of the whole organization.

Other people in the same Entra tenant are then spared the consent prompt and only authenticate.